**After a manual install of the MCP tunnel Helm chart, I can't find any CronJob renewing certificates. Did something fail?**

Nothing failed. MCP tunnels on Claude Platform are in research preview, and Anthropic's Helm chart for them has two install paths. The one without programmatic access is selected like this:

```yaml
setup:
  enabled: false
```

On that path the chart has no cert-renew CronJob. It also skips the setup component, the piece that would otherwise authenticate through Workload Identity Federation, fetch the tunnel token and register a CA with Anthropic. The chart makes no API calls at all in this mode. The path exists for teams that would rather not configure Workload Identity Federation, and in exchange you supply the tunnel token and certificates yourself as Kubernetes Secrets.